**Could you show me sample values for a plugin marketplace response? Field names alone don't tell me much.**

Here is Anthropic's example 200 response from Get Plugin Marketplace (`GET /v1/organizations/plugin_marketplaces/{marketplace_id}`), an endpoint of the Claude API's Plugins API, which only Claude Enterprise organizations can use:

```json
{
  "id": "marketplace_01HxQ3v9KpZ2mTn8RwLc4Ys7",
  "created_at": "2026-03-14T09:26:53.589793Z",
  "default_installation_preference": "auto_install",
  "last_sync_ended_at": "2026-03-14T09:26:53.589793Z",
  "last_sync_read_sha": "9fceb02d0ae598e95dc970b74767f19372d61af8",
  "name": "engineering-tools",
  "owner": {
    "type": "organization"
  },
  "source": "directory",
  "sync_status": "success",
  "type": "plugin_marketplace"
}
```

This marketplace is named `engineering-tools`. Its `type` is `"plugin_marketplace"`, its `default_installation_preference` is `"auto_install"`, and its `owner` is `{"type": "organization"}`. The `source` field reads `"directory"`, and `sync_status` reads `"success"`. These values belong to one sample marketplace, so don't treat them as a list of every value that the fields can hold.